Arbitrary code execution in a consumer's CI is the risk that comes with referencing a GitHub Action through a mutable ref such as `@main` or a tag. Push access to the action's repository is then enough to change what runs in every consuming workflow. To close that gap, the validate-plugins action in `anthropics/claude-plugins-community`, which validates Claude plugin marketplace repositories, states in its release instructions (`RELEASING.md`) that consumers "must pin to a full commit SHA".